**Four rule areas for thinking-enabled tool use**

Thinking-enabled tool use on the Claude API means running a tool loop, the repeated exchange in which Claude calls tools and the application replies, while thinking is switched on. Claude Platform sets rules for it in four areas. The first is which blocks the application sends back. The second is changes made during a turn. Tool choice is the third, and the place where thinking appears is the fourth. A developer who enables thinking in such a loop has all four sets of rules to follow.